**When you want a say in a delegated task**

Wanting to give input on a task points to a specific choice in Claude Cowork. A user getting ready for a major call, for instance, may want to contribute while Claude gathers context from the calendar, email, Slack and notes from earlier meetings. For that situation the fitting option is to work alongside Claude. Scheduled runs, the other way to use Claude Cowork, are meant for when the user's attention is on something else.